The mid-conversation nudge is a short reminder, sent as an extra user message, that asks an executor model to call the advisor tool, the beta Claude API feature that lets it consult a stronger advisor model. It is the route for non-Opus executors when `tool_choice` cannot force the call. Opus executors take a different route: the dedicated prompting guidance for increasing advisor calls on Opus. Neither kind of prompt guarantees that a call happens, so measure how often your executor really consults the advisor.